If an image cannot be inlined for an MCP-app widget, the tool handler falls back to the URL it already had:

```ts
const inlined = await Promise.all(
  items.map(async (it) =>
    it.thumb ? { ...it, thumb: await toDataUrl(it.thumb) ?? it.thumb } : it,
  ),
);
```

The `??` fallback applies because the helper yields `undefined` for a non-OK response or a thrown error. When the fetch, limited by `AbortSignal.timeout(5000)`, succeeds, the result has the form `data:${mime};base64,…`, with `mime` read from `content-type` or set to `image/jpeg` if that header is missing. The helper is `toDataUrl`, from the `build-mcp-app` skill in Anthropic's mcp-server-dev plugin.